Disconnected tunnel clients and permanently archived tunnels can both result from a single exposure in a Claude Enterprise organization with research preview MCP tunnels. Clients disconnect because an Owner rotates every tunnel's **Beta token** as though it had leaked, also contacting the Anthropic account team. Archiving, which can't be undone, comes from the beta tunnel steps for any tunnel whose banner reads "This is a beta tunnel." Checking each tunnel follows. All of this happens once the active keys are revoked, and the trigger is a possibly exposed Tunnels API key.